**Exit code 1 with an error naming a worktree path**

A Claude Code session that exits with code 1 after printing an error about a worktree path may have been handed a location that isn't a directory it can enter. When the location was given as a relative path, the base for resolving it is the directory where the hook ran, with `.` and `..` segments collapsed. Compare the path shown in the error with what the WorktreeCreate hook actually created and returned.